**Q: Can someone show a whole Claude tool definition with one mandatory text argument, an optional list limited to set values, and samples?**

This Claude Messages API tool definition, for the fictional consultancy Meridian, has all three. Its description is cut short here; a real one should run at least three to four sentences.

```json
{
  "name": "lookup_project_status",
  "description": "Returns current facts about a single Meridian …",
  "input_schema": {
    "type": "object",
    "properties": {
      "project_id": {
        "type": "string",
        "description": "Full Meridian job number in the format MEG-YYYY-NNNN, e.g. MEG-2026-0142."
      },
      "fields": {
        "type": "array",
        "items": {
          "type": "string",
          "enum": ["phase", "status", "lead", "hours", "deadline", "site", "client"]
        },
        "description": "Which fields to return. Omit to return everything."
      }
    },
    "required": ["project_id"]
  },
  "input_examples": [
    {"project_id": "MEG-2026-0142", "fields": ["phase", "status"]},
    {"project_id": "MEG-2024-0233"}
  ]
}
```

`project_id` is the required string. `fields` is an optional array whose `enum` limits it to seven values. Both examples must be valid against `input_schema`, or the API returns a 400 error.